**Q: Looking through the round folders from a colleague's `/claude-api hillclimb` run, I found a `change.md` that holds only failure counts and no diff. Did that round break?**

A: Probably not. That is what a categorization round looks like. When a hill-climb of a Claude-powered app against its eval plateaus, one round goes to sorting the remaining failures by root cause, and no content gets edited. The bucket counts are written to that round's `vN/change.md` in the place where the content diff would normally go. The update to the user says how many of the remaining failures aren't gaps in the tuned artifact and what each cluster needs. The rounds that follow should show per-cluster work, such as a grader fix for one group and a harness fix for another.